**Claude Code freezes whenever my SSH connection stalls. Can I prevent that?**

*Same thing happens with a paused tmux control-mode pane. The whole session just hangs mid-task.*

Both are cases of a terminal that has stopped reading output, and Claude Code v2.1.261 or later has a variable for them. Set `CLAUDE_CODE_NONBLOCKING_STDOUT` to `1` in the shell where you launch `claude`:

```bash
export CLAUDE_CODE_NONBLOCKING_STDOUT=1
claude
```

Claude Code then writes terminal output through a second, non-blocking file descriptor. A stalled SSH connection or paused tmux control-mode pane can no longer freeze it mid-session. Check two conditions before relying on it: the variable applies on macOS, Linux and WSL, and it applies when stdout is a terminal.